A veterinary clinic's appointment bot sends its requests to `claude-sonnet-5-5`. Every quarter, Dana tests whether the model still answers and ticks a box in a spreadsheet. A successful call shows only that the model works today. It says nothing about next year.

Claude Platform publishes the answer on the Model deprecations page, https://platform.claude.com/docs/en/about-claude/model-deprecations. It gives the lifecycle status and the retirement commitment for every Claude model, so one visit covers the bot and anything else the clinic runs on Claude.

For Claude Sonnet 5.5, the status is Active (legacy): the model remains available, and Claude Sonnet 5.6 is the current Sonnet model. Its retirement commitment is no sooner than September 28, 2027. Dana can record that date in the spreadsheet and replace her test call with a check of the deprecations page.